To rank its workspaces by Claude spending for one month, a crossword-puzzle publisher's developer planned to download daily figures, sum them in a loop and sort the totals.

That loop is unnecessary with the beta Usage and Cost Analytics API on Claude Platform. `time_bucket_width`, the parameter that slices results into time intervals, has no default. When it's omitted, every combination of `group_by[]` values yields exactly one row spanning the whole requested range, and rows are ranked by `order_by`, largest first.

```
GET /v1/organizations/analytics/cost?starting_at=<start>&ending_at=<end>&group_by[]=workspace_id
```

This query returns one row per workspace for the month, which fits within the 31-day maximum per request. The same rule explains a common surprise: a developer who expects daily figures and leaves the parameter out gets totals for the entire range, with no per-day rows.